**Dynamic Workflows in Claude Managed Agents**

Some jobs divide naturally into pieces that separate workers can take on. Claude Managed Agents, which is in beta, addresses these with dynamic workflows. A dynamic workflow is many agents working through the pieces of a job in phases. The feature fits two situations: a team of agents, and work that fans out.

Consider a developer who must apply the same multi-step revision to hundreds of files in a codebase. The job is large and repeats one procedure across many items, which is the kind of work for which Managed Agents stands as an alternative to building on the Messages API. Since the work fans out over the files, the Managed Agents version could use dynamic workflows. Had the job been small, or had each file needed only a single model call, Managed Agents would not be the intended tool.

Running many agents has a direct consequence for spending. Each agent in a run consumes tokens, so the session needs a budget. A Managed Agents budget's amount is expressed in cents: a value of "500" means $5.

The inputs need preparation as well. With Managed Agents, the job's files have to be uploaded, or a GitHub repository has to be mounted. In the codebase example, mounting the repository meets that requirement. This setup step and the beta status are the two trade-offs to set against a version written on the Messages API.